**Q: A colleague told me one version of Claude's web fetch tool lets you skip cached pages, and he thinks it's the 20260309 one. Is he right?**

He is. In the Claude beta Messages API, `BetaWebFetchTool20260309` is the web fetch tool version described as having a `use_cache` parameter, whose purpose is bypassing cached content.

Take care to pick the right entry, because the `BetaToolUnion` list of tool types includes several dated web fetch versions, such as `BetaWebFetchTool20250910` and `BetaWebFetchTool20260209`. The description in Anthropic's reference that mentions `use_cache` belongs to `BetaWebFetchTool20260309`: "Web fetch tool with use_cache parameter for bypassing cached content."